**Worked Example: Social Posts and a Follow-Up Report with Helena by Enrich Labs**

Suppose a marketer at a small retailer has added Helena by Enrich Labs, a marketing plugin from the Claude marketplace, and wants to announce a new product. The steps below follow the capabilities described in the plugin's listing.

**First request: the posts.** The marketer asks for announcement posts on LinkedIn and Instagram, scheduled for the coming week. This falls within Helena's social media work, which covers drafting, scheduling and publishing. Both networks are supported, as are TikTok, X and Facebook.

**The reply.** The connector lists one tool, `send_turn`. What comes back from Helena includes the final answer, relevant links, and the actions and tools it used, so the marketer can read what was done. The reply also contains a `sessionId`, the value that allows the conversation to be continued.

**Second request: a product video.** Next the marketer asks for an AI-generated clip to accompany the Instagram post. The connector does not offer this, since it provides no AI image, video or audio generation. The clip has to come from somewhere else.

**Third request: results.** After the posts have gone out, the marketer asks how the channels are performing. Helena tracks performance across channels, and its reports cover traffic, leads, conversions, CPA and ROAS. The last two abbreviations commonly mean cost per acquisition and return on ad spend.